**What are these "projects" my team has started making in Cowork, and can I, as the owner, limit who creates them?**

A project in Claude Cowork is a dedicated workspace for organizing tasks, and it has its own files, links, instructions, and memory. Every Cowork user has access to projects. As for limiting them, you can't at this time: projects have no separate admin controls, so owners on Team and Enterprise plans have no way to restrict project creation at the organization level. The Help Center article "Organize your tasks with projects in Cowork" gives the full details on how they work.